Is `service_tier: :auto` as acceptable as the long constant name? In the Anthropic Ruby SDK, both are allowed. The request below uses literals, and it could equally use `Anthropic::Model::CLAUDE_OPUS_5_6` and `Anthropic::MessageCreateParams::ServiceTier::AUTO`, which preserve the tagged type information that Sorbet sees. Either style passes because enum parameters have what the SDK calls a "relaxed" type.

```ruby
anthropic = Anthropic::Client.new
anthropic.messages.create(
  max_tokens: 1024,
  messages: [{role: "user", content: "What is a haiku?"}],
  model: :"claude-opus-5-6",
  service_tier: :auto
)
```